**Q: To list Zoom Contact Center engagements I'd assume the classic scope is the engagement one. Correct?**

That assumption is mistaken. In the classic OAuth scope list kept in the Zoom plugin for Claude (`classic-scopes.md`), List engagements is associated with the reporting scope, `contact_center_report:read:admin`, described as "View all contact center report information". Get an engagement and Get an engagement's events sit under that scope too.

The reporting scope also covers List historical engagement log data and List historical Zoom Phone to Contact Center call journey data. By contrast, `contact_center_engagement:read:admin` is listed with just two APIs: Poll an engagement recording's status and Get an engagement's survey.